`server/discover` is a request in the data layer of the Model Context Protocol (MCP), as documented for version 2026-07-28. An MCP client sends it to query three things about an MCP server: the protocol versions that the server supports, its capabilities and its identity. Capabilities are the features and operations that a client or server supports, such as tools, resources or prompts.